Humantic AI is a plugin listed in the Claude marketplace and made by Humantic AI, Inc. Its listing describes it as "Buyer intelligence for sellers." The plugin connects Claude to Humantic AI for four kinds of work: account research, people research, buyer signals and personalized email. It also adds seven sales skills that make use of that connection.